**Decision guide: what to use after `ant apply` finishes**

`ant apply`, available in `ant` CLI version 1.30.0 or later, keeps Claude API resources in sync with files in a repository. It covers agents, environments, skills, memory stores, deployments and vaults. What you reach for next depends on the goal.

**You want an agent to do work.** Start a Claude Managed Agents session. Sessions are how agents created or changed through `ant apply` get run, and both the `ant` CLI and the SDKs can start one. The CLI suits someone already working in a terminal, while an SDK suits application code that launches the agent.

**You are operating a scheduled deployment.** Scheduled deployments in Claude Managed Agents keep a run history and support pausing. Consult the history when you need to know about past runs, and pause the deployment when you want it to hold off for a while.

**You want to change what an agent is.** Edit its file and run `ant apply` again. With `claude-lock.json` committed (the lockfile that stores the ID of each created resource), the plan shows an update in place of a create. Answering `d` at the confirmation prompt displays a field-by-field diff of that update.

**You want to remove something.** After deleting a resource's file, apply with `--prune`, the flag that removes resources still listed in the lockfile but no longer declared in any file.

As an example, a team that rewrites the system prompt in `agents/summarizer.md` runs `ant apply`, approves the update, and then starts a session from an SDK to try the revised agent.